**Review: pre-rollout script and plan for Claude Desktop on Windows**

A desktop engineer submitted this preparation step for deploying Claude Desktop for Claude for Government. Its purpose is to ready devices for the virtual machine used by Cowork (Claude Desktop's agentic workspace) and by Advanced file analysis in Chat.

```powershell
# Prepare device for Cowork. Targets: laptops and VDI pools.
Enable-WindowsOptionalFeature -Online -FeatureName VirtualMachinePlatform -All -NoRestart
```

**Comment 1: the command is right, but the plan stops too early.** This line enables the **Virtual Machine Platform** optional feature, which every device needs before rollout. It has to run from an elevated PowerShell session, so state that in the plan. Nothing here restarts the device, and the feature takes effect only after a restart. Please schedule one ahead of the app deployment.

**Comment 2: check the storage policies.** The plan mentions that our baseline applies NTFS compression to application data on some devices and Encrypting File System (EFS) on others. Either kind of policy can keep the virtual machine from starting if it covers `%LOCALAPPDATA%\Claude-3p`. Add an exclusion for that folder to both.

**Comment 3: the VDI targets need their own section.** Enabling the feature is not sufficient on virtual desktop infrastructure, where the hosting platform must also expose nested virtualization to the desktops. Two of our pools reset their desktops when users sign out. For those pools, the plan must also keep each user's Windows profile.

**Verdict:** changes requested. Add the restart, the folder exclusion, and the profile handling for the resetting pools, then resubmit.